"My stomach's been doing flips," a participant tells a new sub-investigator, who has to turn that remark into a complete record. Anthropic's clinical-trial-protocol skill, which drafts preliminary protocols rather than approved ones, lists what is documented for each adverse event (AE):

- AE term: the participant's words first, then translated to medical terminology
- Start date: when it first occurred or was first observed
- Stop date: when it resolved or stabilized
- Severity: Grade 1-5 on the Common Terminology Criteria for Adverse Events (CTCAE)
- Seriousness: whether serious adverse event (SAE) criteria are met, yes or no
- Relationship: Not Related, Unlikely, Possible, Probable or Definite
- Action taken: intervention held, dose reduced, discontinued, none, etc.
- Outcome: resolved, resolved with sequelae, ongoing or fatal
- Treatment: medications or interventions given for the AE

Severity and seriousness are separate fields because the skill treats them as different things: a Grade 1 reaction requiring hospitalization is an SAE.